Live translation, Claude's feature for in-person conversations on one shared phone, supports the same languages as voice mode in the Claude apps. Voice mode also supplies a default: the user's own language starts as the one set for voice mode. To pick a different one, the user taps that language on the card showing the two languages, before tapping "Start." Live translation is in beta on Pro, Max, and Ultra plans, in Claude for iOS (iPhone only) and Claude for Android.